**Decision guide: tracing suspect parts with ncr-writeup**

The ncr-writeup skill in Anthropic's Claude for Manufacturing plugin writes nonconformance reports (NCRs) and must say where the suspect parts physically are, which it calls containment. What it instructs Claude to do depends on the situation.

**If no connector is set up:** proceed. The skill requires none and works from pasted findings, inspection exports and uploaded drawings.

**If the parts are on hand:** read the consolidated dataset produced by `data-consolidate`. It covers work orders, lots and on-hand inventory, and its `inventory` tab lists one row per part per location.

**If the parts may have shipped:** go to the ERP system, either Oracle NetSuite or Infor M3, because shipments never appear in the workbook.

**If the ERP is Infor M3:** treat the results as candidates. Its delivery lines have no lot on them, so they match shipments only by part and date, and every candidate stays unverified until it is confirmed.

**If containment places parts at a customer:** draft the escape notification, the notice that covers parts which have reached a customer. The skill has this drafted automatically against its contractual clock.

**If drawings or specs are needed:** Microsoft 365 holds them, along with the quality document library.

**For every new NCR:** search that library for prior NCRs and CAPAs (corrective and preventive actions) at the moment of writing, and report whether the earlier fix held.